**Q: My `claude -p` script says the OAuth session expired. There's no prompt to type `/login` into. How do I fix it?**

Sign in from an interactive session first. Start Claude Code in the same environment the script uses:

```bash
claude
```

Complete `/login` at the prompt, then rerun your non-interactive (`-p`) command.

For automation where nobody can sign in interactively, stop relying on the saved claude.ai login. Claude Code gives you two options: authenticate with the `ANTHROPIC_API_KEY` environment variable, or generate a long-lived token:

```bash
claude setup-token
```

That token is supplied through the `CLAUDE_CODE_OAUTH_TOKEN` environment variable. It can still expire or be revoked, in which case you generate a fresh one and restart with it.